**Design note: dispatching repairs from Claude Opus 5 tickets**

*Context.* Tenants report problems in free text. We call Claude Opus 5 (`claude-opus-5`) through the Claude API with structured outputs, which means sending a JSON schema in `output_config` so that the finished reply follows it. The app sends a worker based on the resulting ticket.

*Schema scope.* The schema lists each field we want and the type of its value. We keep four: `unit`, `trade`, `urgent` and `summary`. A field is added only when the app needs it, since each extra one makes replies slower and costlier.

*Gate 1: did Claude finish?* The response's `stop_reason` reports why Claude stopped. A ticket is parsed only when it equals `end_turn`, meaning the reply is complete. On `max_tokens`, the reply hit the request's limit and we retry with a higher one. On `refusal`, Claude declined to reply, and the building's manager takes the message. On `schema_enforcement_failed`, which matters on models later than Claude 5.5, we may retry once or go to the manager. Any value outside these four means Claude stopped for another reason, and that JSON is never used.

*Gate 2: is the ticket right?* A completed ticket can hold a mistaken detail, for instance the wrong apartment number. Before a worker goes out, the app checks that the tenant lives in the `unit` on the ticket.

*Verification.* To exercise the retry, we temporarily set `max_tokens` to 20 on the first request, which should truncate the reply and trigger the second attempt. The original value goes back in once the test is done.